Sizing table columns with the `docx` JavaScript library calls for the width to be given twice, once for the whole table and again for every cell, with values in DXA (twentieths of a point). At table level this is an array, and at cell level it is an object with a size and a type:

```javascript
// on the Table
columnWidths: [4680, 4680],
// on each TableCell
width: { size: 4680, type: WidthType.DXA },
```

The instruction to use both `columnWidths` and a per-cell `width` comes from the docx skill tutorial `docx-js.md` in the resume-generator demo of anthropics/claude-agent-sdk-demos.